A solo developer has built a recipe-suggestion app on the Claude API. A friend at a larger company calls the same API and reports being able to send far more requests before hitting any ceiling. The developer wonders why two accounts would be treated differently and whether something in the app's code is misconfigured.

A difference in usage tier can explain the gap. On the Claude API, an organization's rate limit, the cap on how fast it can use the API, depends on its usage tier. Tiers are levels that run from Tier 1 to Tier 4, so two organizations sitting at different tiers can have different rate limits. To see where the recipe app stands, the developer opens Settings > Limits, which shows the organization's tier. The Rate limits page in the Claude docs gives more information.